Until a batch commit is made, the translated outputs that parallel migration agents produce exist only as untracked files. For a fan-out of agents, the Claude Code Migration Kit therefore ranks one command as the single most destructive: `git clean`. Among the mutating git commands that the kit's `settings.json` template blocks, this is the one it says it denies "with special prejudice."